**I'm writing retry logic for fallback credit. Which `reason` values give me nothing to fix?**

Among the reasons that `usage.fallback_credit` returns in Claude's fallback credit beta, these are `expired`, `reprice_unavailable`, and `not_enabled`. `expired` means redemption is no longer possible, either because the 5 minutes since the refusal have passed or because a single-use token, the kind that a message thread returns, can't be used. `reprice_unavailable` and `not_enabled` mean the retry was served with no credit, and there is nothing to change in your request. Those two can appear in either redemption mode, so running in `strict` rather than `best_effort` doesn't rule them out.